**The `solo-researcher` control agent in the orchestrator-pattern notebook**

`solo-researcher` is the single-agent control in the Claude Cookbook notebook "Orchestrator pattern: big models for planning, small models for execution" (published July 2, 2026). It is a Managed Agents agent created through the beta namespace of the Python SDK. It runs on the same frontier model as the team's orchestrator and holds the same two web tools as the search workers. Here `ORCHESTRATOR_MODEL`, `BETAS` and the prompt are variables defined elsewhere.

```python
solo = client.beta.agents.create(
    name="solo-researcher",
    model=ORCHESTRATOR_MODEL,
    tools=[
        {
            "type": "agent_toolset_20260401",
            "default_config": {"enabled": False},
            "configs": [
                {"name": "web_search", "enabled": True},
                {"name": "web_fetch", "enabled": True},
            ],
        }
    ],
    system=system_prompt,
    betas=BETAS,
)
```